The analytics dashboard in Claude Enterprise shows adoption and spend trends. It covers spend by model, top consumers, and where usage is climbing. Of the three surfaces for reading spend, the other two being Analytics chat and the Analytics API, the dashboard is the one meant for an admin's regular review.